**Q: Which checks run on the holdings before drift gets calculated?**

The data-sanity gate in the `portfolio-rebalance-review` skill of Claude for Financial Advisors has seven: Temporal, Magnitude, Aggregation, Reconciliation, Completeness, Staleness and Duplication. Reconciliation, for example, compares the holdings total against the reported portfolio value. The `holdings-sanity` subagent runs them, and they are also the checks Claude runs by hand if the subagent is unavailable. When any of them trips, Claude must say so explicitly and state which downstream conclusions, such as drift % or performance %, depend on the suspect figure. The skill's aim is that a bad mark (a wrong valuation) never flows silently into the drift table.